Writing tests for a freight-forwarding app's change viewer, a developer needs to know how many records each edit to one of Claude's stored logins should produce.

A stored login is a credential in a Claude Tag Bundle, and the records are Activity Feed events. A credential event describes the credential, and a rule event describes the hosts and paths that get it. Adding a credential, deleting it and changing its hosts each record both kinds. An addition, for example, yields `ccr_agent_proxy_credential_created` and `ccr_agent_proxy_rule_created`.

The two update events overlap on hosts. `ccr_agent_proxy_credential_updated` covers name, hosts or `auth`. `ccr_agent_proxy_rule_updated` covers a credential's hosts or paths, plus any domain entry change. The tests should allow for `503` responses from the Claude Tag API (beta, Claude Enterprise organizations only), which can record events even if nothing was stored.